Getting Zoom to deliver meeting events to an app means giving it a subscription name, an event notification endpoint URL and a selection of events, then saving and activating the subscription. Those settings are entered after clicking Add Event Subscription, which sits under Feature → Event Subscriptions for the app at marketplace.zoom.us. This Marketplace portal procedure is marked "Recommended for most apps" in "Meeting Details with Event Subscription", a guide in the partner-built Zoom plugin for Claude in anthropics/knowledge-work-plugins.